A Zoom Phone integration that still depends on legacy call log fields can migrate to call history/call element IDs, keeping backward compatibility so that old records continue to work. The partner-built Zoom plugin for Claude lists this migration as the sixth of eight scenarios in its Zoom Phone skill, under the name Call History Modernization. The plugin is found in Anthropic's `knowledge-work-plugins` repository on GitHub.